The hybrid tool design in the `build-mcp-server` skill (mcp-server-dev plugin) mixes that skill's two patterns for Model Context Protocol servers. It promotes the 3–5 most-used actions to dedicated tools and keeps the long tail behind search/execute. Search/execute refers to a pair of tools: `search_actions`, which returns actions matching a natural-language intent, and `execute_action`, which runs an action by ID with a params object.